**Q: Can tamper checks on Access Transparency events run on our own servers, or only through an Anthropic dashboard?**

They run on your servers. Your organization's transparency log, currently in beta, is an append-only, signed record of your Access Transparency events, the Compliance API activities that record access to or preservation of your content by Anthropic. The log provides inclusion proofs and consistency proofs, and you verify them on your own infrastructure, independently of Anthropic's serving systems, to confirm that the record has not been altered.

One condition limits the scope: the events committed to the log are those recorded after your organization's transparency log is created.